**Showing a Claude plugin to one department only**

Engineering needs a particular plugin installed automatically, and no other team should see it. Legal has a plugin that should be offered to its members alone. A single org-wide availability choice can't express either case, so Claude gives admins a per-group override that narrows who sees a bundle of skills and connectors and who receives it by auto-install. That override is plugin sharing to groups, and it sets plugin group access.